**Data handling for Claude's browser use tool**

The browser use tool is a client-side tool. Claude issues calls such as `navigate`, `read_page` and `left_click`, and the developer's application carries them out with its own browser automation. Anthropic does not run the browser actions, and it does not retain page content beyond standard API handling. The browser session, downloads and uploaded files stay in the developer's environment. The screenshots, page text and tab state that the application returns to Claude are ordinary API request content.

Two separate statuses describe how the tool fits data handling programs, and they have different answers.

The first is zero data retention, abbreviated ZDR. Browser use is eligible for ZDR, with restrictions that apply to Covered Models. Content returned in tool results follows the standard retention policy, or the developer's ZDR arrangement if one exists.

The second is HIPAA. Browser use is not eligible, and it falls outside HIPAA readiness. The API does not enforce this by rejecting calls: a request that includes the tool is not blocked. A normal response therefore shows only that the request was accepted, and it gives no evidence of HIPAA coverage.

Both statuses have a stated scope. They apply to the `/v1/messages` endpoint when it is used with the `browser` toolset. A request uses that toolset by placing one entry, with no `name`, in its `tools` array:

```json
{ "type": "browser_toolset_20260801" }
```

A short way to recall the two results is that browser use on `/v1/messages` is ZDR eligible (subject to the Covered Models restrictions) and HIPAA ineligible.